**Our stack spans Google Cloud and Microsoft Foundry. Last I heard, server-side compaction for Claude wasn't offered there. Still true?**

That belief doesn't match current support. Threshold compaction, where the API automatically summarizes older context once input tokens reach a set threshold, is available in beta on both. The supported platforms, all at beta status, are:

- Claude API
- Amazon Bedrock
- Amazon Bedrock (bedrock-runtime)
- Claude Platform on AWS
- Claude Models on Google Cloud (Anthropic managed)
- Claude Models on Google Cloud (Google managed)
- Microsoft Foundry

So either Google Cloud arrangement is covered. The feature's beta header is `compact-2026-01-12`, and Messages API requests opt in with a `compact_20260112` edit in `context_management.edits`.